On his first week, a junior developer at a tutoring startup is asked to rearrange the call screen of a Windows app built from Zoom's .NET quickstart, and then to find where video frames get converted for display. He needs to know which file does what.

The Zoom plugin's UI Integration Guide for Zoom Video SDK Windows (in Anthropic's knowledge-work-plugins repository) lists four files in the `ZoomVideoSDK.WPF` project of the quickstart sample:

- `ZoomSDKInterop.cs` is the WPF-specific interop, which uses `BitmapSource`, the image type that WPF displays.
- `MainWindow.xaml` is the XAML layout.
- `MainWindow.xaml.cs` is the code-behind, which uses the `Dispatcher` to run updates on the UI thread.
- `App.xaml` is the application entry.

His layout work belongs in `MainWindow.xaml`, and the conversion of frames to `BitmapSource` is in `ZoomSDKInterop.cs`.